**I've got a Claude API request built in Java and want a second one that's identical apart from a higher token limit. If I derive it from the first, will I accidentally alter the original?**

The original is safe. In the Anthropic Java SDK, `toBuilder()` converts a built request into a builder that you can adjust and build again:

```java
import com.anthropic.models.messages.MessageCreateParams;
import com.anthropic.models.messages.Model;

MessageCreateParams params = MessageCreateParams.builder()
    .maxTokens(1024L)
    .addUserMessage("Hello, Claude")
    .model(Model.CLAUDE_OPUS_5_6)
    .build();

MessageCreateParams modified = params.toBuilder()
    .maxTokens(2048L)
    .build();
```

After this runs, `modified` has a limit of 2048 tokens along with the same message and model, and `params` still has 1024. Changes made to a builder never reach an object that was built earlier, so you can keep `params` as a template and derive several variants from it.